An ordinary-workload replay of the model × effort walk shows how short this Claude cost search can be. The walk tests cells, each a model tier at an effort level, and steps down a tier on every pass. Replayed against one measured migration, it needed two cells to reach the eventual cost winner. The entry cell, the highest cost-plausible new-generation tier, passed at low effort. The tier beneath it also passed at low effort, though only after the prompt was clean. The walk's next move would be the tier further down, which the actual migration program never tested.